**Learning which breakout room roles a Zoom Windows app receives**

Receiving role assignment callbacks comes first in the Zoom plugin's breakout rooms guide for the Zoom Windows Meeting SDK, kept in Anthropic's knowledge-work-plugins repository. The file `BOControllerEventListener.h` begins with these lines:

```cpp
#pragma once
#include <windows.h>
#include <cstdint>
#include <meeting_service_components/meeting_breakout_rooms_interface_v2.h>
#include <iostream>

using namespace ZOOM_SDK_NAMESPACE;
```

After pulling in that breakout rooms header and `ZOOM_SDK_NAMESPACE`, the file declares a listener class. The interface it implements to get the callbacks is `IMeetingBOControllerEvent`.